Self-hosted workers come under the Claude API restrictions of Claude Managed Agents (beta) in one placement: running inside a cloud sandbox with `limited` networking. As with other sandbox code, the restrictions apply when `allowed_hosts` lets the code reach `api.anthropic.com` and the code calls the Claude API. The API rejects some calls from these sandboxes, and the way to keep affected calls working is to move them out, before December 14, 2026.